# The agent object in Claude Managed Agents

An agent is the persisted, versioned configuration that Managed Agents sessions refer to by ID. It is created with `agents.create()` (`POST /v1/agents`), and most of its fields are optional.

**Required fields.** Every agent needs a `name` and a `model`. The name is a human-readable label of 1 to 256 characters. The model can be given as a bare Claude model ID string such as `"claude-opus-5-6"`, or as an object that takes `id`, `speed`, `effort` and `inference_geo`.

**Behavior and labels.** The `system` field holds the system prompt that defines how the agent behaves, and it allows up to 100K characters. A `description` of the agent may run to 2048 characters. Arbitrary key-value pairs go in `metadata`, which is limited to 16 pairs, with keys no longer than 64 characters and values no longer than 512.

**Tools.** The `tools` array takes up to 256 entries. An entry is one of three kinds: the pre-built Claude Agent tools, identified as `agent_toolset_20260401`; MCP tools, identified as `mcp_toolset`; or a custom client-side tool.

**Delegation.** The `multiagent` object lists the agents this one may hand work to, and it also controls dynamic workflows:

```
{
  type: "multiagent_20261001",
  subagents: {type: "enabled", predefined_agents: [...]},
  workflows: {type: "enabled"}
}
```

The roster is the `predefined_agents` list under `subagents`. Dynamic workflows are on unless they are disabled.